**Vaulted secrets can never reach the sandbox, right?**

*My understanding is that Claude Managed Agents vaults make leaks impossible, so it shouldn't matter which hosts I allow.*

It does matter. Vaults, the Managed Agents credential store, keep credentials out of the sandbox by injecting them into requests on the way out, through Anthropic-side proxies. Responses coming back, however, reach the sandbox unredacted. Suppose the agent calls an endpoint that echoes request headers: the proxy adds the real secret to the outbound request, the endpoint repeats it in its reply, and code in the sandbox can now read it. Any service that sends the credential back opens that path, so allow only hosts you trust.